**Archiving a Managed Agents session with a gcloud access token**

An access token printed by the `gcloud` command line tool authenticates this request, which archives a Claude Managed Agents session (beta):

```bash
curl https://claude.googleapis.com/v1/projects/$ANTHROPIC_GOOGLE_CLOUD_PROJECT/locations/global/workspaces/$ANTHROPIC_GOOGLE_CLOUD_WORKSPACE_ID/invoke/v1/sessions/$SESSION_ID/archive \
    -X POST \
    -H 'Content-Length: 0' \
    -H 'anthropic-version: 2026-10-21' \
    -H 'anthropic-beta: managed-agents-2026-04-01' \
    -H "Authorization: Bearer $(gcloud auth application-default print-access-token)"
```

Project, workspace and session all sit in the path, filled from three shell variables, and the empty body is declared with `Content-Length: 0`. The command is the Google Cloud (Anthropic managed) form of Archive Session.